`crossSessionInbound` is a Claude Code setting that governs incoming cross-session messages. It chooses among three behaviors: Claude Code delivers the messages, shows a notice without delivering them, or refuses them. The key can go in any settings file, which means user (`~/.claude/settings.json`), project (`.claude/settings.json`), local (`.claude/settings.local.json`), or the managed settings your organization deploys.